**How does Rust code know a Claude batch is done?**

Checking once a minute is a simple way to find out whether a batch in Claude's Message Batches API has finished, which can take up to 24 hours. Each round pauses with Tokio (its `time` feature enabled), fetches the batch again through the Anthropic Rust SDK and looks at `processing_status`. The value that stops the loop is `MessageBatchProcessingStatus::Ended`.

```rust
let batches = client.messages().batches();
let mut batch = batches.create(requests).await?;
while batch.processing_status != MessageBatchProcessingStatus::Ended {
    tokio::time::sleep(std::time::Duration::from_secs(60)).await;
    batch = batches.retrieve(&batch.id).await?;
}
```